`managed-agents-2026-04-01` is the beta header that covers workload authorization grants, the JWTs through which agents in Claude Managed Agents obtain access tokens for an MCP server. The feature is in beta on the Claude API and is available by request. It isn't eligible for zero data retention (ZDR), with one exception: self-hosted Managed Agents under Legacy ZDR. Sessions are stateful resources, and their transcripts remain until you delete them.